Long web pages can fill an agent's context when it reads URLs in Claude Managed Agents. To bound how much fetched text gets in, a developer sets a positive integer, for example 50000, on the `web_fetch` entry of the `configs` array in `agent_toolset_20260401`. The bound leaves binary content alone, so a fetched PDF is not capped. This setting, which belongs to `web_fetch` and not to `web_search`, is called `max_content_tokens`.